**Self-Test: Sending Events to Claude Managed Agents Sessions**

Each question concerns events, the typed objects an application sends to a Managed Agents session.

1. A report-writing agent should iterate on its work and be graded against a rubric. Which event begins that?
2. An agent is running and the operator wants to cut in. Which event does it, and which one carries an ordinary user message?
3. Using the Python SDK, write the call that tells a session, at system level, that the user is in the America/New_York timezone. The primary model is Claude Haiku 5.5 and no tool events are pending.
4. A script builds a single `system.message` with 1,200 text items. Is that within the limit?
5. On turn 4 an application sends a `system.message` describing a new persona. Does it affect turn 9, and is the agent's `system` prompt overwritten?

**Answers**

1. `user.define_outcome` starts a rubric-graded iterate loop.
2. `user.interrupt` interrupts the running agent, and `user.message` sends a user message.
3. Claude Haiku 5.5 supports `system.message`, so with `client` as the SDK client and `session` as the existing session:

```python
client.beta.sessions.events.send(
    session.id,
    events=[
        {
            "type": "system.message",
            "content": [
                {"type": "text", "text": "The user's current timezone is America/New_York."},
            ],
        },
    ],
)
```

4. It is not. The `content` field takes at least 1 and at most 1000 text items.
5. Turn 9 is affected, since the content applies to the accompanying turn and all subsequent ones; a different persona, revised constraints and runtime-fetched context are the intended uses. The prompt is not overwritten. The agent definition's `system` field is fixed for the session's lifetime, and the event appends a `role: "system"` turn instead.